**I imported my claude.ai chats into Claude Desktop last week. Will new chats sync over, or will importing again double everything?**

Neither happens. The import from claude.ai into Claude Desktop on 3P (Claude Desktop on a third-party provider) is a one-time copy, and it doesn't stay in sync with claude.ai. You can run it again to pick up newer chats, and doing so doesn't create duplicates.

Rerun it on your cutoff date. Your organization sets that date, and it is the last day users can access work in claude.ai. The import covers your own chats and projects, plus Cowork and Code sessions already on your computer. Plan to move everything else by hand before the cutoff date.